What should a CI job do with its state after a failed apply of Claude API resource files? It should push that state to the default branch exactly as it would after a success, because a partial run still writes down what it created. Discarding the record has one of two results on the following run: duplicates of the new resources, including scheduled deployments, or a refusal to apply when the failed run had updated a resource too. The record is `claude-lock.json`, the lockfile of the `ant` CLI's `ant apply`.